The Web command channel example in the Zoom plugin of Anthropic's knowledge-work-plugins repository sends Zoom Video SDK commands as `JSON.stringify({ type, data })`. On receipt, it parses `payload.text` with `JSON.parse` inside a try/catch and logs the raw text if that block throws. Parsed commands go to `handleCommand`, which dispatches on `data.type` in a switch statement with a default case for unknown types.

```javascript
try {
    const data = JSON.parse(payload.text);
    console.log('Command received:', data);
    handleCommand(data);
} catch (e) {
    console.log('Raw command received:', payload.text);
}
```